**Our custom Skill ships with big CSV reference tables, which compress really well. Which number counts toward the Claude API upload cap, packed or unpacked?**

Unpacked. The total upload for a custom Agent Skill has to be under 30 MB, and that figure is measured uncompressed. A zip archive is an accepted upload format, but compression buys no extra room. Add up the raw sizes of `SKILL.md`, your scripts and those CSV tables. If the tables come to 38 MB on disk and shrink to 4 MB in the archive, the bundle is still over the limit, and you need to trim content until the uncompressed total falls below 30 MB.